**Keeping `ref_5` meaning "Pricing"**

If `ref_5` pointed to the "Pricing" link in one page read, it has to keep that number for as long as the tab stays on the page, because Claude may still be holding it and renumbering invalidates it silently. This stability is the job of the executor, the application code behind the Claude API's browser use tool (`browser_toolset_20260801`). The executor creates the element references, saves an accessibility-node ID, selector or equivalent for each, and resolves a returned reference to its node. Numbering may change once the tab navigates.